An internal wiki bot for a bicycle-repair chain prints "no cap" beside Claude Opus 4.x models, because the lookup for its workspace returned nothing about them. A teammate is about to raise concurrency on the strength of that label.

The label is wrong. The Rate Limits API's workspace endpoint, `/v1/organizations/workspaces/{workspace_id}/rate_limits`, lists only overrides by default. A rate limit group (for models, a set of versions sharing limits) that is absent from `data` has no workspace override at all. The workspace inherits the organization-level limits for that group; it is not unlimited.

The bot should fall back to the organization's entry, fetched in Python with Admin API credentials:

```python
import anthropic

client = anthropic.Anthropic()
for entry in client.organization.rate_limits.list(model="claude-opus-4-8"):
    for limit in entry.limits:
        print(limit.type, limit.value)
```

Adding `include_inherited=true` to the workspace request also surfaces the inherited values.